**Q: I'm weighing Claude Fable 5.2 against Claude Opus 5.5 using Anthropic's SWE-bench Pro numbers. Were they tested under identical conditions?**

Only the problem set is matched. Claude Fable 5.2's figures on this coding benchmark come from one run at `low` effort and one at `high`, graded in containers with no network access. The reference solution fails without network access on 15 of the 478 problems used for Opus 5.5 comparisons, which leaves 463.

The Claude Fable 5.1 and Claude Opus 5.5 figures set beside them were graded with network access, so the grading setup differs.

Claude Fable 5.2's costs are also estimates. Anthropic's metering prices prior prompt as a cache read and new tokens as a 5-minute cache write. For Fable 5.2, it was applied to each attempt's token totals instead of each request.